Claude's learning mode works like a good tutor, according to Anthropic's higher education page. In this mode, Claude asks questions that help users find the answers themselves. Anthropic describes what this means for two groups: students develop transferable skills, and faculty get a thinking partner who can hold the thread of a long research conversation.